Runtime keeps accruing on a Claude Managed Agents thread during a long MCP call, because the thread's status remains `running` throughout. Progress reports from the MCP server are invisible to the agent over that period. A client needs no new event types: the events match those of an ordinary MCP tool call, and `agent.mcp_tool_result` marks the end. These properties describe an MCP Task, available in the Managed Agents beta for sessions with async tools.